`ctx.mcpReq.signal` is the v2 counterpart of `extra.signal` from v1 of the MCP TypeScript SDK, available on a handler's context. The mcp-builder skill's SDK v2 quality checklist says requests that an MCP server makes to upstream services should pass `ctx.mcpReq.signal` and should have a timeout. The next checklist item covers typing: use strict TypeScript, avoid `any`, and validate upstream data wherever it feeds a tool result's `structuredContent`.